Regional endpoints (CRIS) for Claude on Amazon Bedrock's `bedrock-runtime` endpoint route traffic through specific geographic regions. They are required where data residency and compliance requirements apply. On Claude 4.5 and later models outside AWS GovCloud, they cost 10 percent more than global endpoints, Bedrock's dynamically routed endpoint type. A regional prefix on the model ID, such as `us.` or `au.`, selects one, provided the model takes that prefix.